A record of contract renewals has to outlast updates to the plugin that uses it. For that reason the file `renewal-register.yaml` is kept in the config directory, at `~/.claude/plugins/config/claude-for-legal/commercial-legal/renewal-register.yaml`. Reading this file is the first instruction given to Claude by renewal-tracker, the skill in Anthropic's claude-for-legal commercial-legal plugin that surfaces what is renewing and when cancellation is due.